Samuel administers an Anthropic organization with several workspaces, and a team lead asks him which of them send spans to a particular collector. A telemetry destination belongs to the organization, and a workspace's spans go to every enabled destination that covers it, so coverage is what he has to check. The Anthropic Terraform provider's `anthropic_beta_telemetry_destination` data source reports it in the read-only `workspaces` block, which says which of the organization's workspaces the destination covers. That block has three nested attributes: `all`, `exclude` and `include`. Samuel looks the destination up by its `tdst_...` ID and outputs the whole block:

```hcl
data "anthropic_beta_telemetry_destination" "shared" {
  destination_id = "tdst_..."
}

output "coverage" {
  value = data.anthropic_beta_telemetry_destination.shared.workspaces
}
```

The result shows him the `all`, `exclude` and `include` attributes for that destination.